**Q: Quick check: when Terraform lists a vault's credentials through the Anthropic provider, archived ones are left out unless I ask for them, right?**

That's right. The `anthropic_beta_vault_credentials` data source, part of the public-beta Anthropic Terraform provider (`anthropics/anthropic`), has an optional Boolean argument named `include_archived`. It controls whether archived credentials appear in the results, and it defaults to `false`. To get archived credentials in the list as well, set it to `true`:

```hcl
data "anthropic_beta_vault_credentials" "with_archived" {
  vault_id         = var.vault_id
  include_archived = true
}
```

Each returned item has an `archived_at` attribute, which gives the time the credential was archived and is null for a credential that is not archived.